**Half a file in a tool call**

Claude starts a `write_file` call, and the output limit arrives while the `contents` argument is still being generated. For a tool declared with `eager_input_streaming: True`, Anthropic's Python SDK parses what it received into a partial object, and running the tool would save an incomplete file. A manual Claude API loop detects the situation by testing `stop_reason == "max_tokens"` before executing anything.

```python
truncated = response.stop_reason == "max_tokens"
tool_uses = [b for b in response.content if b.type == "tool_use"]
if truncated and tool_uses:
    raise RuntimeError("tool input was cut off")
```